**I dropped a beta header during cleanup, and now my object token fails**

*Claude API. The retry after a refusal worked until I trimmed our `anthropic-beta` list. Aren't both token formats always accepted?*

Only one of them is accepted without the header. A fallback credit token, the value from a refusal that you pass when retrying on another model, can be a string or an object. The object form depends on the request carrying the `fallback-credit-2026-07-01` beta. Without it you get a 400 `invalid_request_error`:

```text
fallback_credit_token: Input should be a valid string
```

You have two fixes: put `fallback-credit-2026-07-01` back on the request, or send the token as a plain string. While you review the header list, keep the betas identical on the refused request and the retry, since a beta on only one of them can fail the match.